Zoom Developer Support, at https://devsupport.zoom.us/, is where the Zoom plugin's Meeting SDK troubleshooting guide sends developers who need help with a Zoom Meeting SDK problem. Contacting it is the last of four steps. The first three are to collect SDK logs, to note the SDK version and platform, and to document the steps that reproduce the problem. The guide also lists the Zoom developer forum at https://devforum.zoom.us/.